Marcus operates a coding agent for a small publisher. After a week in staging he wants to update what its sessions start with, and he wants a way to halt things if a session misbehaves.

The openshell-policy reference in anthropics/claude-quickstarts, built on Claude Managed Agents and NVIDIA OpenShell, gives the operator commands for both. A profile is the configuration for one kind of agent, and its starting grants live in `policy.yaml`. Marcus runs `agentpolicy promote` or `agentpolicy shrink` by hand, and each prints a proved change to those starting grants as a diff that he can read. Adding `--apply` writes the change.

For halting, `agentpolicy stop` and `agentpolicy resume` are the kill switch, used on demand. The circuit breaker in the reviewer service, `agentpolicy grow`, uses the same path. About eight seconds pass before the empty policy takes effect.